`max_list_cost.amount` gives the size of a session budget, the hard spend cap on a session in Claude Managed Agents (beta `managed-agents-2026-04-01`). The value is in minor units, meaning cents, and it is sent as an integer string in quotes. An amount of `"2500"` therefore means $25.00, and `"4000"` means $40.00.

```json
"budget": {
  "type": "limit",
  "max_list_cost": { "amount": "4000", "currency": "USD" }
}
```